**Q: I pasted JSON into the Claude Code managed settings editor on claude.ai and it says `Errors detected in schema`. I'm sure the key is real. Am I blocked from saving?**

No, you can still save. That editor is where Owners on Team and Enterprise plans define server-managed settings, the configuration Claude Code fetches from Anthropic's servers. Its schema can lag behind Claude Code releases, so it sometimes flags valid JSON.

Look at the underlined part. If it is a documented setting value or hook event, and it isn't a duplicate key, click **Save with errors**. Claude Code validates your settings itself when it loads them.